**Removing Claude Tag data across an entire Enterprise Grid**

Clearing Claude Tag data from a whole Slack Enterprise Grid can take more than one step. Workspaces that were paired individually must each be disconnected, and while any of them remains connected, it keeps its data, and account links and the sessions, memory, and routines of channels shared across workspaces can remain too. For the workspaces with no pairing of their own, the step is an Owner disconnecting the Enterprise Grid. It ends Claude's responses there, deletes what a workspace disconnect would delete, and additionally deletes the app's installation credentials for those workspaces.